**Tracing exercise: three calls to `safe_replace`**

An application that implements Claude's text editor tool (`str_replace_based_edit_tool`) has to execute the `str_replace` command itself. The command needs an exact match for the old text, and the application must ensure there is one match only or report an error. This Python helper does so:

```python
def safe_replace(file_path, old_text, new_text):
    """Replace text only if there's exactly one match."""
    with open(file_path, "r", encoding="utf-8") as f:
        content = f.read()

    count = content.count(old_text)
    if count == 0:
        return "Error: No match found"
    elif count > 1:
        return f"Error: Found {count} matches"
    else:
        new_content = content.replace(old_text, new_text)
        # Write ? for invalid Unicode, since an error here would leave the file empty
        with open(file_path, "w", encoding="utf-8", errors="replace") as f:
            f.write(new_content)
        return "Successfully replaced text"
```

Suppose `cart.py` contains:

```python
total = 0
total += price
total += tax
```

Predict the return value for each `old_text`, starting from that file every time.

| `old_text` | `count` | Return value | File written? |
| --- | --- | --- | --- |
| `total +=` | 2 | `Error: Found 2 matches` | No |
| `total+= tax` | 0 | `Error: No match found` | No |
| `total += tax` | 1 | `Successfully replaced text` | Yes |

Row two fails over a single missing space, which shows how literal the comparison is. Only row three reaches `content.replace` and the write.

Rows one and two go back to Claude in a `tool_result` block with `"is_error": true`. The message can be fuller than the helper's short strings. One example for several matches is "Error: Found 3 matches for replacement text. Please provide more context to make a unique match." For zero matches, an example is "Error: No match found for replacement. Please check your text and try again."